**Q: Agents can run tests on code, sure. But anything that isn't code just has to wait for a human to check it, doesn't it?**

Much of it can be checked earlier. Anthropic reports in "Building effective human-agent teams" that the best long-running agents have many different ways to verify their work before a human looks at it. Code has tests, and the article says most other work can be verified as well. Its example is technical docs, which can have rubrics and style guides applied to them. When humans set the bar and ensure that all work assigned to an agent can be vetted, the article says, quality stays high and doesn't drift from the original intention.